Jonas, a contractor, has finished a project for a client that routed Claude Code through an LLM gateway, a proxy in front of the model provider. He wants to dictate prompts again and pair live sessions with his own account, but the client's settings are still on his machine.

To restore voice dictation and Remote Control in Claude Code, he logs in with claude.ai and unsets the gateway variables that each feature checks:

* Voice dictation: unset the gateway credential, meaning `ANTHROPIC_API_KEY`, `ANTHROPIC_AUTH_TOKEN`, or an `apiKeyHelper`.
* Remote Control: unset the gateway credential and also `ANTHROPIC_BASE_URL`.

Clearing only the credential brings back dictation but leaves Remote Control disabled as long as the base URL points at a non-Anthropic host. There is one exception: both features stay unavailable with company sign-in, where the user signs in to the gateway with a company account.